Running a single Claude Managed Agents session on global inference, while the shared agent stays pinned to `"us"`, takes no edit to the agent. The session gets its own model config at creation, subject to two limits: the workspace's `allowed_inference_geos` must permit the geo, and members of a multiagent roster must still match. In the Python SDK (0.121.0 or later), the mechanism is an `agent_with_overrides` object, with `client`, `agent_id` and `env_id` already defined:

```python
session = client.beta.sessions.create(
    agent={"type": "agent_with_overrides", "id": agent_id,
           "model": {"id": "claude-sonnet-5-5", "inference_geo": "global"}},
    environment_id=env_id,
    betas=["managed-agents-2026-04-01"],
)
print(session.agent.model.inference_geo)
```